A marketing analyst's laptop is filling up, and he has been digging through hidden folders in his file manager to guess how much room Claude's chats and files take. His company runs Claude Desktop on third-party (3P), which keeps conversations on the device.

The app has a built-in view for this: the **Storage** window, which shows how much disk space Claude uses on the device. There are two ways to open it. He can go to **Settings > Desktop app** and click **Manage** next to **Storage**. He can also enter this command in the message box in the Claude tab or the Code tab:

```
/storage
```

The window requires Claude Desktop 3.6556.1 or later, so an older installation needs an update first. Besides showing disk use, the window lets him free up space that his own sessions take, and those deletions can't be undone.